**Where do a session's files end up if it was never given a `/workspace` volume? I figured the server stores them somewhere.**

They exist only in the sandbox. On a self-hosted Claude Managed Agents server, a session without a `/workspace` volume loses its files when its sandbox, the container or pod that runs its commands, goes away.

Keep this in mind before pausing an agent. A pause ends the sandboxes of the agent's sessions, including idle ones, and unpausing doesn't restore processes, logs, or files outside a `/workspace` volume. If such a session holds something you need, copy it from the container or pod while it is still running, with a tool that doesn't follow symbolic links, such as `tar`.